**Landing in the old copy of a conversation**

After a Claude Code conversation moves to the background, there is an old copy and a newer one. Since January 5, 2027, opening the old copy tells you what happened and displays the command for opening the newer one. Claude Code 2.1.359 delivered this as an improvement to resuming conversations that had moved to the background.